**What is deleted when a plugin marketplace is removed**

Removing a marketplace in Claude Code deletes the settings and the saved data of its plugins. Since release 2.1.327, the question shown ahead of the removal states this outright, so the loss is known before the marketplace goes. The improved question is part of this command:

```
/plugin
```